**Silence doesn't prove a Claude Code plugin hook is fixed**

After a plugin hook complains that its directory is missing, seeing no further errors in the Claude Code transcript doesn't tell you the hook works again. Each combination of hook event and command gets that failure reported a single time in a session. What does confirm the outcome is the text that `/reload-plugins` prints, such as `Reloaded:` with no errors line. This once-per-session limit applies to the failure `Plugin directory does not exist`.